**Get Tunnel (Claude API)**

Get Tunnel is the Claude API endpoint `GET /v1/tunnels/{tunnel_id}`. It fetches one MCP tunnel, identified by the ID placed in the URL path. The endpoint belongs to the Tunnels API, which is in research preview and may change without a deprecation period. Every call to it needs the header `anthropic-beta: mcp-tunnels-2026-06-22`.

```bash
curl https://api.anthropic.com/v1/tunnels/$TUNNEL_ID \
    -H 'anthropic-version: 2026-10-21' \
    -H 'anthropic-beta: mcp-tunnels-2026-06-22' \
    -H "Authorization: Bearer $ANTHROPIC_API_KEY"
```